# Troubleshooting: Claude usage is higher than expected

**Symptom.** A Claude usage bill is larger than you anticipated, or you cannot tell when a rate limit will kick in.

**Check the unit first.** Claude usage is measured in tokens. The same unit applies whether you are monitoring a usage bill or watching for a rate limit, so both questions call for an understanding of tokens.

**If you cannot estimate what an input will use.** Go to "Tokens: why some inputs cost more than others," found in the "Going deeper" part of the "How AI works" collection on Claude Academy. It teaches what a token is and how tokens encode meaning. It also teaches the skill that this problem needs, which is predicting how many tokens a piece of text will use.

**If you do not know where the tokens are going.** The other "Going deeper" item, "How context affects Claude's performance and cost," shows where you might be using more tokens than expected. It also explains where Claude's answers come from.

**Before you cut anything.** Everything Claude knows about the world comes from one of two places: it was baked into the model during training, or it is part of the current context. Cost therefore has to be weighed against quality, and "How context affects Claude's performance and cost" teaches how to be intentional about that tradeoff.